Marcus handles retention for a coffee subscription business. He wants a series of messages that runs on its own, with different paths for different customers, and he wants to retire an older series that no longer fits.

Attentive calls these automated programs journeys, and the Attentive MCP server, which connects an Attentive account to Claude and other AI assistants, has features for them. According to its Claude marketplace listing, users can build automated journeys from templates or supported triggers, add and edit steps and branches, and publish, pause or archive journeys.

Marcus can start from a template or from a trigger, provided the trigger is a supported one. Branches give him the separate paths, publishing launches the new journey, and archiving handles the old one. The server instructs the assistant to request his confirmation before changing live programs.